No restart is required after changing who can reach a Claude Code assistant over iMessage. Running an `/imessage:access` command, such as `/imessage:access allow +15551234567` (a sample number), has immediate effect. This works because each inbound message causes the iMessage channel plugin to read its policy file again, and that file is `access.json`.